Three fields on the `agent.custom_tool_use` event tell a Claude Managed Agents (beta) client what to run: `name` identifies the custom tool, `id` identifies the call, and `input` holds the arguments. With async tools on, a Python client passes the last two to a background thread and carries on:

```python
for event in stream:
    if event.type == "agent.custom_tool_use" and event.name == "deploy":
        threading.Thread(target=deploy, args=(event.id, event.input)).start()
        send_message("While that runs, draft the release note.")
```

`deploy` is the client's function that runs the tool and sends its result, and `send_message` sends a `user.message` event. This code skips the permission outcome, so it suits only tools on `always_allow`.